**`client.beta.sessions.update` in the Python SDK**

`client.beta.sessions.update` changes the tools and MCP servers of a Claude Managed Agents session (beta). It takes the session ID and an `agent` object, and each array that it receives fully replaces the old value. Here `client` is the SDK client and `session` is an existing `idle` session with no open workflow run:

```python
client.beta.sessions.update(
    session.id,
    agent={
        "tools": [
            {"type": "agent_toolset_20260401"},
            {"type": "mcp_toolset", "mcp_server_name": "linear"},
        ],
        "mcp_servers": [
            {"type": "url", "name": "linear", "url": "https://mcp.linear.app/sse"}
        ],
    },
)
```

The `mcp_server_name` of the `mcp_toolset` entry, `linear`, matches the server's `name`.